Unexpected log-outs can follow the final step of moving Claude for M365's Bedrock direct connection to an Entra application you own. A connection that is still renewing through Anthropic's Entra application ends at its next renewal: the add-in logs the user out, and the user signs back in through your application. The trigger is removing Anthropic's application ID from the IAM trust policy and the identity provider's client ID list, a step that belongs after the new manifests have arrived for your users.